**What goes in the Authorization header for Claude user profiles on Google Cloud?**

*I'm porting a script from api.anthropic.com to Google Cloud (Anthropic managed). It's still a bearer header, so can I leave my Anthropic key in there?*

The header name and the `Bearer` scheme stay, but the credential changes. A Create User Profile request on Google Cloud (Anthropic managed) authenticates with a Google access token, which curl can fetch inline from `gcloud`:

```bash
curl https://claude.googleapis.com/v1/projects/$ANTHROPIC_GOOGLE_CLOUD_PROJECT/locations/global/claudeOrganization/invoke/v1/user_profiles \
    -H 'Content-Type: application/json' \
    -H 'anthropic-version: 2026-10-21' \
    -H "Authorization: Bearer $(gcloud auth application-default print-access-token)" \
    -d '{"metadata": {}, "name": "Example User"}'
```

Keep the double quotes around that header so the shell runs `gcloud auth application-default print-access-token` and substitutes the token it prints.